**Computer use on macOS and Finder access**

Computer use in Claude Code on macOS changed in version 2.1.243 (August 25, 2026). Clicking the desktop, the Dock or a Finder window now required the user to grant Finder through the access dialog. This put Finder on the same footing as any other app that computer use interacts with.